**Q: What is Claude told to do in an asset-comps analysis when two documents give different numbers for the same thing?**

The asset-comps writing style guide in anthropics/life-sciences tells Claude to cite both and explain which figure is used. Its sample case has a press release and ClinicalTrials.gov disagreeing on enrollment, and the registry figure is chosen:

```markdown
The press release reports [200 patients](source1), while ClinicalTrials.gov shows [180 enrolled](source2).
The registry figure of 180 is used.
```

For ranking sources by quality, the guide does not set out its own hierarchy. It defers to the priority order in another file, `00-research-standards.md`, so that research and writing resolve conflicts the same way.